**Tool search and `defer_loading` on the Claude API**

Tool search, combined with `defer_loading` set on rarely-used tools, makes a Claude API request load those tool definitions only when they are needed. It is meant for requests with many tool schemas or heavy ones. The saving appears once the schemas run past roughly 10K tokens, a size that MCP servers reach quickly. Below that threshold, the search step is overhead, so a request with a small set of light schemas has no cost reason to adopt it.